A Claude Managed Agents session is a stateful resource, and its transcript stays in place until you delete it. Removal is an action that the developer takes. This persistence is part of the data handling terms for the feature, which is in beta on the Claude API and Claude Platform on AWS. Those terms also list Managed Agents as not eligible for zero data retention (ZDR), except for self-hosted Managed Agents under Legacy ZDR.